A case ID that is a UUID without an `rvc_` prefix is normal for Enterprise Frontier Safeguards (EFS, beta) on Claude Models on Google Cloud (Google managed). So is a path like `gs://YOUR_BUCKET/review-cases/`, which contains no organization ID. A platform familiar with EFS on Claude Platform will meet these two differences when it reviews possible-misuse findings, known as Safety Cases, along with a third: Google Cloud platforms can't use the Safety Cases API.